A game developer named Ilya has finished an hour of work on save files with Claude Code and now wants to move on to menu animations, an unrelated job. He has been quitting and relaunching the tool to get a fresh start, and he worries about losing the earlier discussion. The session command `/clear` does what he needs. Typed at the Claude Code prompt after the program has started, rather than in the shell, it begins a new conversation:

```text
/clear
```

The conversation about save files can still be reached. If a related question comes up later, Ilya types `/resume` in Claude Code to pick the previous conversation up again.